**Archiving a subagent thread that is still working (Claude Managed Agents beta)**

Suppose a subagent in a Claude Managed Agents multiagent session is still running and you want its thread archived. The archive call won't succeed yet, because it works only on idle threads. Stop the thread by sending an interrupt that names it, then archive it. If the subagent is merely blocked waiting for your client, with the stop reason `requires_action`, skip the interrupt: that state already qualifies as `idle`. The Python SDK sequence for the running case uses `user.interrupt` with `session_thread_id`:

```python
client.beta.sessions.events.send(
    session.id,
    events=[{"type": "user.interrupt", "session_thread_id": thread.id}],
)
archived = client.beta.sessions.threads.archive(thread.id, session_id=session.id)
print(archived.status, archived.archived_at)
```